An operations analyst at a retail company keeps a spreadsheet of the tools that the recruiting team wants to adopt. One column records each tool's release stage, and she needs to fill it in for the link between Claude and the company's hiring data in Greenhouse.

The answer is on the Greenhouse plugin's listing in the Claude marketplace, which says: "Greenhouse MCP is in open beta." She can enter "open beta" in her column, noting that the status describes Greenhouse MCP and that it comes from the listing. The status matters to her team because the plugin's skills depend on MCP access: its configure skill shows which skills a user's MCP access unlocks and which scopes a Site Admin must add.